Administering a Claude Platform organization through Terraform means working with the beta Anthropic provider's organization types. Workspaces and the members in them use `anthropic_workspace` and `anthropic_workspace_member`. A service account is `anthropic_service_account`, and `anthropic_workspace_service_account` adds one to a workspace. Federation setup spans `anthropic_federation_issuer`, `anthropic_federation_rule` and `anthropic_federation_rule_workspace`. External keys are managed with `anthropic_external_key`. None of these eight names contains `beta`.